**How to Audit a GA4 Property and Then Fix It with Google Analytics Skills by PaidSync.ai**

Two skills in the Google Analytics Skills by PaidSync.ai plugin fit together in sequence: one examines a Google Analytics 4 (GA4) property, and the other corrects the setup problems that an audit finds.

**Step 1: Choose how to supply data.** The plugin works from your GA4 exports, or live through the connector that comes bundled with it. That connector is called Paidsync, and the address it connects to is `mcp.paidsync.ai`.

**Step 2: Run the audit.** The `ga4-property-audit` skill reviews a property end to end. Its coverage includes property settings, data streams, enhanced measurement, data retention, key events, custom dimensions, the Google Ads link and internal traffic.

**Step 3: Move to the fixes.** The `ga4-tracking-fix` skill is meant for GA4 setup problems found in an audit. Among the changes it can make are these:

- marking or unmarking key events
- registering custom dimensions
- linking Google Ads
- setting data retention
- adjusting enhanced measurement

**Step 4: Approve each change.** The fix skill proceeds one approved change at a time. This matches what the plugin's listing in the Claude marketplace says about the skills generally, which is that they ask for your approval before any change.

As an illustration, suppose the audit shows that Google Ads is not linked and that a custom dimension has not been registered. With `ga4-tracking-fix`, those would be two separate changes, and each would need its own approval.